A dental office manager skims front-desk applications and finds herself reacting to names, headshots, graduation dates and how far away people live. She wants a ranking that those details don't touch.

The hiring-screener skill in Anthropic's small-business plugin tells Claude not to score, rank or comment on these signals, or let them influence the ordering. Its fair-screening reference gives a reason for each:

- A name is a proxy for ethnicity, gender and national origin.
- Age, graduation years and "digital native" reads are age discrimination, directly.
- Gender, pronouns and a photo are protected and irrelevant to the work.
- Address, neighborhood and a guess about the commute are a proxy for race and class.

On the last point the reference says, "Let the candidate judge their own commute." An applicant living across town is scored on the job post's requirements, the same as one who lives nearby.